Non-blocking subagent delegation for a Claude Fable 5.1 coding agent, in which the lead (delegating) agent continues while its subagents run, is built from three pieces. First, the tool that starts a subagent returns immediately. Second, each subagent's result goes back to the lead in a later `user` message once it is ready. Third, the lead has a separate tool that it can call when it wants to wait for a result.